**A cloud provider that the request can't use**

Registering a bucket as External Storage in the Claude API means picking a provider in `provider_config`, either Amazon S3 (`"type": "aws"`) or Google Cloud Storage (`"type": "gcp"`). A given request may not be able to use External Storage on the provider it picked. The beta endpoint `POST /v1/organizations/external_storage`, called with `anthropic-beta: efs-2026-10-01`, then answers with HTTP 400, and the message of the error states why. This failure is identified by the code `provider_not_allowed` in `error.details.error_code`.